Three kinds of sub-transactions can be removed from a TRES Finance query with a single flag each. Spam goes away with `excludeSpam: true`, gas or fee entries with `excludeGasFees: true`, and entries already rolled up by a rollup rule with `excludeRollups: true`. A fourth flag works the other way and restricts results to internal transfers: `internalTransfer: true`. The tres-rollup-rules skill in the TRES Finance plugin for Claude Code lists all four as filters on the GraphQL `subTransaction` query.